A team building a network-monitoring product sees two model names, Claude Fable 5.1 and Claude Mythos 5.1. One engineer has started a spreadsheet to compare their context windows, output limits and token prices, expecting to find a trade-off.

The columns will match. Claude Mythos 5.1 is the same model as Claude Fable 5.1, with the same specifications and the same pricing. Its context window is 1M tokens, its maximum output on the synchronous Messages API is 128K tokens, and its base price is $10 per million input tokens and $50 per million output tokens.

What separates Claude Mythos 5.1 is who may use it. It is available only to organizations verified through Anthropic's verification programs. The team's question is therefore one of eligibility, since the specifications and prices give no grounds for choosing between the two names.